**Q: I can GET one of our Claude Tag domain entries without trouble, but DELETE returns 400 with `domain_read_only`. Would updating it to something harmless work as a substitute?**

It won't. That error code means the entry's `read_only` field is `true`, and the Claude Tag API (beta, Claude Enterprise organizations only) rejects updates and deletes of such an entry alike. Both `POST /domains/{domain_id}` and `DELETE /domains/{domain_id}` return `400` with `domain_read_only`.

Reading remains possible, which is why your GET succeeds. Every domain entry in a response includes the `read_only` Boolean, so a script that manages a Bundle's domains can check it first and skip those entries. In the Java and PHP SDKs the field is `readOnly`, and in C# and Go it is `ReadOnly`.